A software vendor sells a document-sorting agent to customers who buy AI services in different ways: some through AWS, some through Google Cloud, some directly from Anthropic. The developer needs approval rules for tool calls and is considering a home-made gate in case no built-in control exists on some of them.

Permission policies in Claude Managed Agents control which tool calls can run, and they are available in beta on four platforms: the Claude API, Amazon Bedrock, Claude Platform on AWS, and Claude Models on Google Cloud (Anthropic managed). The policy types are `auto` (the server allows, denies or asks), `always_ask` (each call waits for approval) and `always_allow` (no check).

Amazon Bedrock needs extra attention because some behavior differs there. An agent toolset or MCP toolset sent with no policy gets `auto`, or `always_ask` where `auto` isn't available.